An administrator's `org:admin` token may reach well beyond its own workspace on Anthropic's Admin API and still fail on webhooks. The thing to check is which workspace the token is bound to. If it is neither the Default Workspace nor no workspace at all, the token is shut out, and an Admin API key or a suitably bound token is needed. The endpoints with this rule are the organization webhooks endpoints, `/v1/organizations/webhooks`.